**Two similar buttons, and Claude picked the other one**

A form with look-alike buttons next to each other can lead Claude, working through the computer use tool, to click an element that was never intended. Visually similar neighbors are one likely cause, and wording that could refer to more than one control is the other. Dividing the task into smaller steps is one fix. The other is to state the control's color, label and location, so that "Submit" becomes "the blue Submit button in the bottom-right". Instructions written this way are called positional prompts.